A subagent in Claude Code is a specialized AI assistant that the main conversation hands a task to. It runs in a context window of its own and has a custom system prompt, access to a specific set of tools, and your permission rules, which are the settings entries that allow, ask about, or deny tool use. When the delegated work is finished, the subagent sends a summary back to the main conversation. Explore, Plan, and general-purpose are among the subagents that come built in.